Boat owners book berths at a marina by text message, and a new hire has one afternoon to get vessel name, length and arrival date out of those messages using Python. She wants the whole sequence, start to finish.

Structured outputs on Claude Platform make Claude's reply follow a JSON schema sent with the request. In the Anthropic Python SDK, extraction takes three steps. First, describe the fields as a Pydantic model. Second, call `client.messages.parse` with `model`, `max_tokens`, `output_format` and `messages`. Third, read the extracted data from `response.parsed_output`.

```python
import anthropic
from pydantic import BaseModel

class BerthRequest(BaseModel):
    vessel_name: str
    length_meters: float
    arrival_date: str

client = anthropic.Anthropic()
text = "Need a spot for Sea Wren, 11.5 m, arriving 2024-07-09."

response = client.messages.parse(
    model="claude-opus-5-6",
    max_tokens=4096,
    output_format=BerthRequest,
    messages=[{"role": "user", "content": f"Extract the berth request from: {text}"}],
)
print(response.parsed_output)
```